**I assumed that switching the `thinking` setting halfway through a tool loop would throw an error if it weren't allowed. It didn't, so I'm fine, right?**

Not quite. An assistant turn, meaning the whole tool loop up to Claude's full response, runs with a single thinking setting. When the setting changes between a tool call and its result, the Claude API returns no error, but three things follow. The request is served with thinking off, the API can strip thinking blocks that would leave the turn invalid, and cached messages miss.

To find out whether Claude thought, check the response for `thinking` blocks. Let the loop finish first, then change `thinking` for the next turn.